**Keeping a managed agent's web tools on chosen sites**

Suppose a Claude Managed Agents agent should fetch pages only from one documentation site. The limit goes on the `web_fetch` entry in the `agent_toolset_20260401` `configs` array:

```json
{"name": "web_fetch", "allowed_domains": ["example.com"]}
```

The `web_search` entry can be restricted in the same way. Beyond site limits, the search entry takes `user_location` and the fetch entry takes `max_content_tokens`. To name permitted sites use `allowed_domains`, and to name excluded sites use `blocked_domains`.